**The `name` key in each web tool config (Python)**

`name` tells Claude Managed Agents (beta header `managed-agents-2026-04-01`) which tool an entry in `configs` applies to. In the Python SDK, `configs` sits inside the `agent_toolset_20260401` item of the `tools` list passed to `client.beta.agents.create`. Here the entry named `web_search` gets an allowlist of two hosts, and the entry named `web_fetch` gets a one-host blocklist.

```python
client = Anthropic()

agent = client.beta.agents.create(
    name="Research Agent",
    model="claude-opus-5-6",
    tools=[{
        "type": "agent_toolset_20260401",
        "configs": [
            {"name": "web_search", "allowed_domains": ["docs.example.com", "arxiv.org"]},
            {"name": "web_fetch", "blocked_domains": ["ads.example.com"]},
        ],
    }],
)
```